**Reading how an agent's MCP server tools are configured**

For tools that come from an MCP server, Terraform reports the server's name as the String `mcp_server_name`, a list of config entries as `configs`, and the resolved default configuration covering all of that server's tools as `default_config`. None of the three is writable here. They are grouped, in the `anthropic_beta_agents` data source of the beta Anthropic Terraform provider, under the block `mcp_toolset`.

```
items.tools.mcp_toolset.mcp_server_name
items.tools.mcp_toolset.configs
items.tools.mcp_toolset.default_config
```